**Q: If I close my terminal tonight and run `claude --continue` tomorrow, Claude Code picks up watching my pull request again, right?**

No. A watch, which is Claude's ongoing work on a pull request after `/ship`'s review or after you type `/steward`, lives only as long as the process running it. Closing the terminal is one way that process ends. When you later run this in your shell:

```bash
claude --continue
```

you get your conversation back, but the watch doesn't come with it. The `Stopped watching` line reports the reason as `a watch doesn't carry over when a session is resumed`. If that line offers a command, type it to begin a new watch.